`client.beta.sessions.events.stream(session.id)` is the method in the TypeScript SDK (`@anthropic-ai/sdk`) that opens a server-sent events (SSE) stream for a Claude Managed Agents session. It sits in the SDK's `beta` namespace. Awaiting the call gives you an async iterable, which you read with `for await`, branching on each event's `type` field.

```typescript
const stream = await client.beta.sessions.events.stream(session.id);

for await (const event of stream) {
  switch (event.type) {
    case "agent.message":
      // handle the agent's output
      break;
    case "session.status_idle":
      // inspect event.stop_reason
      break;
  }
}
```